**Is it possible to be throttled by the Claude API without ever reaching my token-per-minute limits? A colleague claims so, and it sounds wrong to me.**

Your colleague is right. Besides limits on input tokens per minute (ITPM) and output tokens per minute (OTPM), the Claude API has a ramp limit, which caps how quickly your organization's token usage on a model can grow. When usage climbs sharply, requests can come back with a 429 error although you are still below both your ITPM and your OTPM limits.

The sharp increase doesn't have to last long. A burst of requests packed into a few seconds can count as one too. So the speed at which your usage grows matters, in addition to the level it reaches.